A support lead at a small software company has an AI agent that triages customer email, but it only does so when someone opens a chat and asks it to check the inbox. Overnight, urgent messages sit unread because nobody is there to ask.

The Model Context Protocol (MCP) is request-driven: a user or a model asks, and a server answers. The piece that covers things happening unprompted is MCP Events, an official MCP extension (in Beta) with the identifier `io.modelcontextprotocol/events`. With it, an MCP client subscribes to events in an upstream system, such as a new email, a push to a repository or a production incident, and passes arguments that narrow what it wants. When a matching event occurs, the agent can react even though no user is present. For the support lead, that means subscribing the agent's client to new-email events on a mail server that supports the extension.